# Test plan: four regression cases before pointing an agent at Claude Opus 5.6

Each case below targets a way that a tool-using Messages API agent can break on `claude-opus-5-6`.

**Case 1: the first block isn't text.** Feed the parser a response that begins with a `thinking` block. Thinking is always on for Claude Opus 5.6, so this is normal. Code from Claude Opus 4.8, 4.7, 4.6, 4.5 or 4.1, where thinking is off unless asked for, is the likely offender. `content[0].text` fails the test, as does a stream handler that assumes text comes first. This Python loop passes:

```python
for block in response.content:
    if block.type == "text":
        print(block.text)
```

**Case 2: the round trip is lossless.** Compare the assistant message received with the one sent back alongside tool results. They must match, empty `thinking` blocks included, because edited, reordered or partly dropped thinking blocks cause a 400 error.

**Case 3: narration still shows.** Run a task with several tool calls and inspect the screen, since no error will flag this one. Claude Opus 5, 4.8, 4.7, 4.6, 4.5, 4.1 and Claude Sonnet 5 put all text between tool calls in `text` blocks. Claude Opus 5.6 places text longer than a sentence or two in `thinking` blocks, which are empty unless the `display` field of `thinking` requests summaries.

**Case 4: no budget remains.** Exercise every request path and fail on this 400 error:

```text
"thinking.type.enabled" is not supported for this model. Use "thinking.type.adaptive" and "output_config.effort" to control thinking behavior.
```

It identifies a leftover `budget_tokens` thinking budget, which code for Claude Opus 4.6, 4.5 or 4.1 may contain.